Filing clearly baseless content reports about Claude again and again can have a consequence: Anthropic may stop processing that person's notices when they are frequently and manifestly unfounded. Repeatedly supplying manifestly illegal content carries a different consequence, because then the Claude user can be suspended. Neither step comes unannounced, since Anthropic warns the person first. Both are rights of suspension that Anthropic reserves, and both are tied to frequent behavior.